# Briefing: "The Claude Cowork product guide"

**What it is.** "The Claude Cowork product guide" is a practical guide from Anthropic, published on June 5, 2026, for people getting started with Claude Cowork, the company's knowledge work agent. Its stated subject is the workflows, habits and plugins that turn ideas into polished deliverables.

**Capabilities.** The guide explains what separates Claude Cowork from conversational AI tools and sets out the product's core capabilities. Four of those capabilities are named in Anthropic's announcement of the guide:

- local file access
- subagents
- long-running work
- scheduled tasks

**Getting set up.** A new user will find three preparatory topics covered. The guide describes setup and system requirements, explains the permissions model, and suggests what to try first.

**Workflows.** Seven common Claude Cowork workflows are presented. Research briefs, meeting prep and recurring reports are three of the seven.

**Plugins.** The guide also shows how to use plugins in Claude Cowork for specific kinds of knowledge work. Marketing and product management are the two fields that Anthropic gives as examples.

**Where to look.** Someone who has never used Claude Cowork has the material on setup, requirements, permissions and first tasks. A reader who wants established patterns of use has the seven workflows. A marketer or product manager has the coverage of plugins aimed at particular kinds of knowledge work.